**Once a Business Associate Agreement with Anthropic is signed, every feature falls under it, web search included. Have I got that right?**

No. As part of Anthropic's Business Associate Agreement (BAA), customers of Anthropic's HIPAA-eligible services are subject to certain configuration requirements. They also face limitations on which features and integrations are available. Web search is a specific example: the BAA would not apply to use of the web search functionality. It is only one example, so don't read it as the full list of limitations. The BAA itself is only available to customers who use Anthropic's HIPAA-eligible services, including those that qualify for zero data retention.